# Three Ways to Test Claude Code Base Action, Compared

Claude Code Base Action is the GitHub Action that runs Claude Code within GitHub Actions workflows. Its contributing guide describes three kinds of testing, which differ in where they run and what they need.

| Method | How it starts | What it involves |
|---|---|---|
| Unit tests | `bun test` | Run through the Bun runtime |
| Integration tests | `./test-local.sh` | Run the GitHub Action workflow locally using Docker |
| Real workflow test | A `uses:` line in a test repository | Runs the contributor's branch in GitHub Actions itself |

**Unit tests** take a single command, `bun test`.

**Integration tests** carry more conditions. The `./test-local.sh` script requires `ANTHROPIC_API_KEY` to be set. It depends on `act`, a tool from the nektos/act project, and installs it if it is missing, a step that requires Homebrew on macOS. The script also adapts to one kind of hardware: on Apple Silicon Macs it adds the flag `--container-architecture linux/amd64` automatically, to avoid compatibility issues.

**A real workflow test** moves off the contributor's machine. The contributor creates a test repository and names their own branch as the action source in a workflow there:

```yaml
uses: your-username/claude-code-base-action@your-branch
```

The last two methods are not alternatives to each other. For changes that modify the action, the guide lists them as consecutive steps: first test locally with `./test-local.sh`, then test in a real GitHub Actions workflow.